# Configuration review: a Claude Desktop organization limit for Windows

An administrator runs Claude Desktop on 3P with the Claude API and wants **Sign in with Claude Console** to accept only the company's Console organization. The draft for Windows devices on 5.11492.0 or later reads:

| Key | Value | Where it is set |
|---|---|---|
| `forceLoginOrgUUID` | `["<Claude organization ID>"]` | managed profile |
| `enforceConsoleSignInOrgList` | `true` | bootstrap server |

**Comment 1: the enforcement key is in the wrong place.** The app reads `enforceConsoleSignInOrgList` only from the managed profile that holds `forceLoginOrgUUID`. A value from a bootstrap server or the admin console isn't read. Check the registry value type as well, because on Windows a key with a type that the app skips counts as unset, and the list goes unenforced.

**Comment 2: as drafted, nothing is blocked.** `forceLoginOrgUUID` by itself doesn't limit Claude Console sign-in. When a user picks an organization that the key omits, Claude Desktop 4.16336.0 or later writes a warning to `main.log` and uses the sign-in anyway.

**Comment 3: the Console organization is missing.** A Claude organization's ID doesn't cover a Console organization. Copy the **Organization ID** from **Settings > Organization** in Claude Console and add it to the JSON array:

```json
["<Claude organization ID>", "<Console organization ID>"]
```

**Comment 4: don't use a placeholder value in the meantime.** With enforcement on, `[]` or an unreadable list allows no Console organization at all, while an unset or blank `forceLoginOrgUUID` means the enforcement key limits nothing. An unreadable `enforceConsoleSignInOrgList` is treated as `true`.